`claude_chat_snapshot_created`, `claude_chat_snapshot_deleted` and `claude_chat_snapshot_viewed` are the Claude Compliance API activity types that track chat sharing through snapshots. The first records a user creating or sharing a chat snapshot, and the second records a user deleting or unsharing one. The third records a view of a snapshot, covering authenticated views as well as public, unauthenticated ones. They are returned by `GET /v1/compliance/activities`.